`build-mcpb`, one of three skills in Anthropic's `mcp-server-dev` plugin, packages a local stdio MCP server together with its runtime. Because the runtime travels with the server, users can install the result without Node or Python. The skill is meant for servers that must touch the local machine.